**Minimum Claude Desktop version for the Code tab in Claude for Government**

The Code tab in Claude Desktop began to need version 3.1623.4 or later with Claude for Government release 2026.11.17.1, a breaking change. Members running an older version see the message **This version of Claude Desktop is too old for the Code tab** until they update the app. The requirement was specific to the Code tab and did not affect Chat or Cowork.